**Q: If Claude Desktop resumes an interrupted turn on my SSH host, it knows which commands already finished, right? I had a database migration running.**

Don't count on that. When the Claude Code engine in a Claude Desktop SSH remote session ends in the middle of a turn and the app continues that turn with a fresh engine, a command that was cut off can be in an unclear state. A migration or a delete may have been left half done, or it may still be running on the host somewhere Claude Desktop can't see it. Claude can also start that same command a second time as part of the continued turn. For your migration, that means it could be partly applied, still going, or launched again.